Five minutes can pass before a long Claude response pauses, and a 5-minute prompt cache may have expired by then. The request that picks up the turn then writes the prompt to the cache once more. This is one of the usage rules for prompt caching with Resumable Messages, the Claude API's beta feature for resuming turns. The other rule concerns what is counted: complete blocks, as far as a cache breakpoint, appear as either cache reads or cache writes.